# Exercise with model answer: what can the dashboard claim?

**Exercise.** A dashboard built on the Claude Compliance API labels each item "present", "probably deleted" or "unknown". Assign a label to each observation and justify it.

1. A chat ID that worked last week now returns a 404 whose message names the chat.
2. A file in the new projects experience returns 404. The dashboard stored its ID before the file was last saved.
3. A project in the new projects experience returns 404.
4. Deleting such a project returns 403 with `error.details.error_code` set to `organization_compliance_restricted`.
5. Deleting such a project returns 403 with no error code and a message starting `Your API key can delete this kind of`.

**Model answer.**

1. *Probably deleted.* Compliance API deletes are permanent, and a known ID that turns into a resource-naming 404 usually points to a delete call or a retention policy. Had the item been a file or an artifact, a user deleting its chat in claude.ai would be a third candidate.
2. *Unknown.* An ID from before the last save usually returns 404 while the file stays in place, so this response does not show deletion.
3. *Unknown.* The API does not return every project of this kind, which leaves the fate of the project and its files open.
4. *Unknown.* This request deleted nothing, yet the same response can follow an earlier call that removed the project.
5. *Unknown*, for the same reason: the refusal can also appear once the project has already been deleted.

No observation earns "present", including the two refused deletes.